**Q: Our organization is a CMEK org and we want to call Claude Fable 5.2. Can we keep `strict: true` on our tools if we only drop the JSON response format?**

No, both have to go. In a CMEK organization, structured outputs are not available for Claude Fable or Claude Mythos models, and that covers both halves of the feature: strict tool use (`strict: true`, which holds tool inputs to their schemas) and JSON outputs (`output_config.format`, which controls the response format).

For Claude API requests to those models from a CMEK organization, leave out `strict` on your tools and leave out `output_config.format`. Your application then takes over the checking: validate Claude's output in your own code before you rely on it.